**I pulled Cowork transcripts from the local session endpoints. Is that everything?** *Our Claude Enterprise users run Cowork in a few different ways.*

It may not be, because Cowork appears in both session families of the Compliance API. Cowork sessions on users' machines are local sessions, captured while the user is signed in with a Claude Enterprise account, and those are the ones you fetched. Cowork sessions started on claude.ai web or mobile are remote sessions, which run in the cloud in Anthropic-managed environments, and their transcripts come from the remote session endpoints.

Query both families to cover Cowork. When you add the remote calls, allow for their second request budget on top of the 600 requests per minute shared by all `/v1/compliance/*` endpoints.